SEP-2484, the Model Context Protocol (MCP) Process proposal created on 2026-03-27, is not retroactive. It requires a merged conformance scenario and a traceability file before a Standards Track SEP that changes observable protocol behavior can be marked `Final`, but SEPs that had reached `Final` before it took effect are not required to add conformance tests. Contributions of tests for those earlier SEPs are still welcome in the conformance repository.